# Troubleshooting: an MCP server's skills are missing in Claude Code

**Symptom:** An MCP server that provides skills is connected, but typing `/` in Claude Code shows none of its `<server>:<skill>` entries.

**Check the sign-in and plan.** Signing in with `/login` on a Pro, Max, or Ultra plan gives you MCP skills by default. On a Team or Enterprise plan, `/login` leaves them off until the organization turns them on. That default changes on January 21, 2027, when they turn on for Team and Enterprise, except in organizations with a compliance setting such as HIPAA, zero data retention, or customer-managed encryption keys.

**Check whether the skill comes from a connector.** An API key, a Console login, or a long-lived token from a Pro, Max, Ultra, Team, or Enterprise plan has MCP skills on, but claude.ai connectors don't load under those sign-ins. Only skills from other MCP servers appear. These sign-ins also lose MCP skills entirely if the organization uses zero data retention or customer-managed encryption keys, or has turned product feedback off.

**Check the model.** The session needs a Fable model, or Claude Opus 4.8, Sonnet 5, Haiku 5.5, or later.

**Check the connection.** Outside a cloud provider, Claude Code must connect directly to Anthropic with feature flag fetching on. A custom `ANTHROPIC_BASE_URL`, an `apiKeyHelper`, or `ANTHROPIC_AUTH_TOKEN` rules MCP skills out. Cloud providers have their own endpoint requirement instead.

**Check the kind of session.** MCP skills aren't supported in `claude -p`, GitHub Actions, or the Agent SDK, so a skill that loads in an interactive terminal will be absent there.